The tooling lead at a robotics startup has **Auto mode** running in Code sessions and wants to decide which model performs the safety check behind it. She changed the order of the model picker, expecting that to be the control, and is unsure it did anything.

The setting she needs in Claude Desktop on 3P is `autoModeClassifierModel`. It sets the model for Claude Code's built-in safety check in Auto mode, and it does so until that check ends. The picker is a different matter, filled by `inferenceModels`.

One other setting can win over her choice. Claude Code managed settings that set `CLAUDE_CODE_AUTO_MODE_MODEL` can take priority over `autoModeClassifierModel`. If her company also deploys Claude Code managed settings, she should check them for that variable before assuming that the desktop key decides the model.